**Q: What exact combination of settings gives me no thinking on Claude Sonnet 5.5 without tripping a 400?**

Send the `between_tools` thinking type, which is how Claude Sonnet 5.5 turns thinking off, with effort at `high` or below:

```json
"thinking": {"type": "between_tools"},
"output_config": {"effort": "medium"}
```

Two more conditions apply: the `thinking` object can hold no other field, and you cannot change effort per message. If those limits don't suit your app, leave thinking on and use a lower effort.

The Claude API returns a 400 for `between_tools` in two situations: when effort is `xhigh` or `max`, and when the request goes to any model other than Claude Sonnet 5.5. In both, omit `thinking` from the request.